Jamal writes a script that logs details about his team's Claude Code sessions, and he wants each entry to record how hard Claude was set to work. So far he has asked teammates to export that value by hand, and they forget.

Claude Code already supplies it. In Bash tool subprocesses and hook commands, it automatically sets the environment variable `CLAUDE_EFFORT` to the effort level setting at the moment the subprocess starts. The value is `low`, `medium`, `high`, `xhigh`, or `max`, and it matches the `effort.level` field passed to hooks. A hook command can read it directly:

```bash
echo "effort=${CLAUDE_EFFORT:-unset}" >> ~/effort.log
```

The `unset` fallback is needed because Claude Code sets `CLAUDE_EFFORT` only when the current model supports the effort parameter. With any other model the variable is not set.